One read-only call shows who a member shared a plugin with. Three calls read, set and remove access to organization-owned plugins. Four list, upload, look up and download versions. Five handle plugins themselves, and another five handle marketplaces. Those groups are shares, installation settings, plugin versions, plugins and plugin marketplaces, and together they form the 18 endpoints and five resources of the Plugins API for Claude Enterprise.